`max_tokens` and `budget_tokens` play different roles in extended thinking, the deprecated `"enabled"` thinking type on Claude Platform. `max_tokens` is the hard limit. `budget_tokens`, which must be at least 1,024, is not enforced when it's used up, so actual thinking can fall short of the value or go over it. A developer who needs a firm cap on token use should rely on `max_tokens`.